**Configuration keys in Claude Desktop on 3P**

Claude Desktop on third-party (3P) takes its settings from the keys listed in its configuration reference, and that one set of keys serves every kind of deployment. Configuration on the device and the Enterprise Admin Console differ in three respects: the place where an administrator sets the keys, the route by which the keys reach the app, and the format in which the values are written. Picking a deployment type therefore decides storage, delivery and value format, while the keys themselves stay the same.